A bedtime-story app must always cap its requests to Claude at 1024 tokens, and its Rust developer has been confirming this by printing parameters and reading them. He wants an automatic check with a fixed reply.

The Anthropic Rust SDK (beta) supplies a mock client through the `test-util` Cargo feature: `cargo add anthropic --features test-util`. He queues responses on the mock, runs his code against it, and inspects the requests that it recorded:

```rust
use anthropic::{
    transport::mock::MockHttpClient,
    types::messages::{Message, MessageCreateParams, MessageParam, Model},
};

#[tokio::main]
async fn main() -> anthropic::Result<()> {
    let api = MockHttpClient::new();
    api.push_message(Message::mock("Once upon a time"));

    let params = MessageCreateParams::builder()
        .model(Model::ClaudeOpus5_6)
        .max_tokens(1024)
        .messages([MessageParam::user("Tell a story")])
        .build();
    let message = api.client().messages().create(params).await?;

    assert_eq!(message.text(), "Once upon a time");
    assert_eq!(api.last_request().json()["max_tokens"], 1024);
    Ok(())
}
```

Here `push_message` queues the reply, and `last_request()` exposes what was sent.